**Entering supplier rates into itinovo**

Season, room, board and occupancy are the four dimensions by which a supplier's rates are entered into itinovo, the CRM for travel agencies, tour operators and DMCs, when Claude loads a price list or contract. The input can be a PDF, a spreadsheet or a web page the user opened, and it goes in as the supplier together with those rates. The itinovo CRM plugin provides this through its load-supplier-price-list skill.